**Q: Our plugin touches several tools. Will Claude walk me through each connector as it finds it, or do I see them all at once?**

You see them all at once. Anthropic's cowork-plugin-customizer skill, part of the knowledge-work-plugins repository, has Claude search for MCP connectors tool by tool during Phase 4 (Search for Useful MCPs), but it tells Claude not to present MCPs one at a time during that phase. Claude is instead told to collect all the MCP results and present them together in the summary that follows customization. That final summary shows which MCPs were connected during setup and which ones you should still connect.